`onMeetingStatusChanged(MeetingStatus status, int iResult)` is the SDK callback that reports the join outcome in the Zoom plugin's Linux Meeting SDK bot example. A status of `MEETING_STATUS_INMEETING` counts as a successful join. On `MEETING_STATUS_FAILED`, the code compares `iResult` with `MEETING_FAIL_OBF_OWNER_NOT_IN_MEETING` to flag that the owner of the OBF ("on behalf of") token is absent.

```cpp
if (status == MEETING_STATUS_INMEETING) {
    joinSuccessful = true;
    callbackCV.notify_one();
} else if (status == MEETING_STATUS_FAILED) {
    if (iResult == MEETING_FAIL_OBF_OWNER_NOT_IN_MEETING) {
        ownerNotPresentError = true;
    }
    joinSuccessful = false;
    callbackCV.notify_one();
}
```